Financial institutions and e-commerce organizations that want Claude-powered AI agents, AI workflows or agentic commerce running in production are the clients addressed by one Select firm on the Claude marketplace's Service partners page. By its own description, it works through a proprietary platform named AIConsole and a team of 100+ experts in AI, banking and technology. The firm is 10Clouds Financial Institutions.